**An auto mode denial caused by a missing review result**

An LLM gateway or proxy that cuts responses short or makes review results unreadable can lead Claude Code to deny actions in auto mode. A response ending early or unreadable results trigger this on every type of connection, and direct Anthropic API connections add a third trigger: the server's check on the action fails, for example by timing out. In all three cases Claude Code has no verdict and refuses to run the action unchecked. This is how server-side classifier review handles an action the server gave no verdict for.